A ride-booking company has a production EKS cluster, a staging cluster and GitHub Actions pipelines. Four teams share the production cluster, and all of them want keyless access to the Claude API. The platform engineer is unsure whether to register something for each team, each cluster, or the company as a whole.

Workload Identity Federation splits this across two resources. A federation issuer registers an identity provider, and you typically register one for each environment. Production EKS, staging and GitHub Actions therefore become three separate issuers. A federation rule binds an issuer to a service account, and one issuer can carry many rules: one for each team, namespace, or permission level. The four production teams do not need four issuers. They can share the production issuer, with a rule apiece that maps their tokens to a service account.